**Q: Doing a cost model for a 20-step data-gathering agent. Under programmatic tool calling, which number drives tokens?**

The size of the script's final output. With programmatic tool calling (PTC) on the Claude API, Claude writes a script that calls tools from the code execution container, and intermediate results go to that script, not into Claude's context. Token cost therefore scales with what the script finally returns, not with the intermediate tool results.

A 20-step agent fits one of the two workloads that PTC suits: many sequential tool calls. The other is large intermediate results that you want filtered before they hit the context window. With standard tool use, each of those steps would be a round trip adding tokens and latency.